`clean_text` is the Python cleanup function in the Claude Cookbook guide "Summarization with Claude". It receives text extracted from a PDF and applies two regular expression substitutions before the text goes into a prompt for Claude. The first collapses each run of whitespace into a single space. The second is aimed at page numbers, matching digits that sit alone between newlines. Finally, the function returns the string with leading and trailing whitespace stripped.

```python
import re

def clean_text(text):
    text = re.sub(r"\s+", " ", text)
    text = re.sub(r"\n\s*\d+\s*\n", "\n", text)
    return text.strip()
```